# How to choose sign-in and credential keys in Claude Desktop managed configuration

Claude Desktop settings are deployed either as MDM keys (plist or registry) or as JSON (a local file or bootstrap remote configuration). The steps below cover four credential-related settings from June and July 2026.

**1. Pick the Entra ID flow for Foundry inference.** The enum `inferenceFoundryAuthFlow` shipped in v1.19367.0 (2026-07-07) with two values, `device-code` and `browser`. In JSON it looks like this:

```json
{ "inference": { "credential": { "authFlow": "device-code" } } }
```

**2. Decide on the Microsoft 365 native sign-in broker.** The same release added the enum `microsoftAuthBroker`, which took `auto` or `disabled`. Delivery of this key by a bootstrap server was added in v1.25927.0 (2026-08-04).

```json
{ "authentication": { "microsoftAuthBroker": "disabled" } }
```

**3. Adjust the scope request for Vertex workforce OIDC sign-in.** OIDC (OpenID Connect) sign-in requests a list of scopes. To leave `offline_access` out of that request, use the boolean subfield `inferenceVertexWorkforceOidc.omitOfflineAccess`, which v1.17377.1 (2026-06-30) introduced:

```json
{
  "inference": {
    "credential": {
      "oidc": { "omitOfflineAccess": true }
    }
  }
}
```

**4. Time the credential refresh for a managed MCP server.** An entry in `managedMcpServers` can have a `headersHelper` that re-runs ahead of credential expiry. Release v1.21459.0 (2026-07-14) added the integer `managedMcpServers[].headersHelperRefreshBufferSec` to set that lead time. Left unset, it is 60 seconds; a value of 120 makes the helper re-run two minutes before the credential expires.

Steps 1 and 3 both write inside `inference.credential`, although their MDM key names are specific to Foundry and to Vertex.